**Where does Anthropic's "Build a tool-using agent" tutorial end up? Is the final version just a longer while loop?**

The final version has no while loop. The tutorial builds a calendar agent on the Claude API in five rings, each a complete program that adds one concept. Rings 2 through 4 write the agentic loop by hand, and by Ring 4 the agent works with several tools, answers parallel calls and survives tool errors. Ring 5 collapses all of that into the tool runner, an SDK abstraction in the beta namespace (`client.beta.messages.tool_runner()` in Python, `client.beta.messages.toolRunner()` in TypeScript). You define each tool as a function, pass in the list, and retrieve the final message when the loop completes. Error wrapping, result formatting and conversation management happen inside the runner.